Before a session volume is deleted from a full disk, its container has to be found and stopped in self-hosted Claude Managed Agents on Docker Compose. Pick a session that you can do without by reading volume names, which follow `<project>-ws-<session-id>`, in the output of `docker system df -v`. The session ID then leads to the container through `docker ps --filter label=cma-server.session=<session-id>`. A session that is consuming the disk gets the same treatment. The container is both stopped and removed when you run `docker stop`.